**A locally run MCP server that can't reach the internet**

An IT administrator at an insurance brokerage deployed a small tool server that starts on each laptop and calls a vendor's API. Claude Desktop on 3P works through the proxy, yet the server's outbound calls fail.

The server is a local (`stdio`) entry in `managedMcpServers`, the managed list of MCP servers. The app gives such servers no proxy variables, even when `egressProxyUrl` or `egressProxyPacUrl` pins a proxy for the app.

The fix belongs in the entry. He can set `HTTPS_PROXY` in the entry's `env`, with a value such as `http://proxy.example.com:8080`, or have the entry's `envHelper` script print it. When he configures the server in the admin console, he uses the **Environment helper script** field. Remote managed MCP servers need none of this, because the app makes those connections through its own proxy.